**I'm new to coding. Does Claude Code have anything meant for learners?**

*I just started using Claude Code, and I'd like to pick things up along the way instead of only getting finished code. Is there some teaching-oriented option built in, or do I have to make my own?*

Look at output styles. Claude Code released that feature in version 1.0.81 on August 14, 2025, and the release included two new built-in educational output styles. Their names are "Explanatory" and "Learning". Both shipped with Claude Code as built-ins, so you didn't need to write either one yourself. Anything older than 1.0.81 predates output styles, and `claude --version` shows the version you have installed.